**Reading `doctor` output: network check versus error text**

*Two hosts, two results from the MCP tunnel client's `doctor` (Claude Enterprise). One fails at DNS. The other prints an error message I don't recognize. Same fix?*

Those are different fixes. A failing DNS check, and likewise a failing TCP check, sends you to the firewall: put your rules next to the outbound connections that the tunnel stack makes and look for what doesn't line up.

For the second host, take the message and look it up among the tunnel client errors. The same lookup applies when the error shows up in the tunnel client's log instead of in the `doctor` output, so read both.

Failures of the TLS check and the `local proxy` check have separate fixes of their own.